Confirmation from Anthropic's account team is the condition for going without the Platform Zero Data Retention terms on certain Claude-based offerings. The path starts when people outside your company use your product or service yet have no ability to prompt or direct the model. You then classify each offering. The terms drop away for those offerings only once the account team agrees that everything you have counts as a non-promptable offering.